**`"disabled"` isn't a switch for hiding thinking text**

`thinking: {"type": "disabled"}` turns thinking off on Claude models that permit it, but models with thinking always on reject it with a 400 `invalid_request_error`. Anyone sending it to such a model merely to keep reasoning out of the response can remove it and lose nothing: always-on models omit the thinking text by default. Dropping the `thinking` field selects adaptive thinking, and the request no longer hits this error.